An auction site sends thousands of item descriptions an hour through a cataloging tool, using its own Claude API key. The tool's developer plans to stop holding that key and wonders whose limits the traffic will count against afterward.

The answer is the developer's. When a customer moves from their API key to Linked billing, part of the Claude Platform OAuth beta, the customer is billed but the requests run in your organization. Your rate limits and your data terms apply to them.

These settings and agreements of the customer don't apply:

- zero data retention
- business associate agreement (BAA)
- customer-managed encryption keys (CMEK)
- IP allowlist

Weigh this before the move. For the auction site, the developer checks that the tool's own rate limits can absorb the added volume.